The example call for the Claude API's beta Approve Spend Limit Increase Request endpoint, which approves a pending request for a higher per-user spend limit, sends three headers:

```bash
-H 'Content-Type: application/json' \
-H 'anthropic-version: 2026-10-21' \
-H "Authorization: Bearer $ANTHROPIC_API_KEY"
```

`Authorization` carries the API key as a bearer token, `Content-Type` declares the JSON body, and `anthropic-version` is set to `2026-10-21`. Of these, `anthropic-version` is listed as an optional string header for the endpoint.